Priya and her husband run their household together, and both know roughly what they spent last year. The total doesn't settle their kitchen-table argument, which is about why things turned out the way they did.

PocketSmith pitches its Claude marketplace connector, PocketSmith Complete Access, at this kind of question. The listing says the connector goes beyond "what did I spend?" by uncovering unusual merchant and timing patterns and by showing what spending reveals about a user's priorities. It speaks of turning years of financial data into answers, stories and decisions.

Once Claude is connected to their PocketSmith data, the couple asks in plain language. PocketSmith's own examples include "why does my cash flow dip next month?" and "what changed our net worth most this year?" Priya can put either one to Claude as written.